Noor has Claude Code try risky changes in a git worktree, a separate checkout of her repository. Once the experiment is over, she wants the session to step back out of it. She also wants a quick search job handed to an agent on a different model than the rest of her work.

Claude Code 2.1.72, released on March 10, 2026, covered both needs through Claude's tools. It added the `ExitWorktree` tool, which leaves a session entered with `EnterWorktree`. It also restored the `model` parameter on the Agent tool, which overrides the model for a single invocation. On 2.1.72 or later, Noor can ask Claude to leave the worktree when the experiment is done, and to use a particular model for one agent call.